Where do the bucket and keys go when Claude runs through the Anthropic managed option on Google Cloud? Keys that your organization manages, known as CMEK, live in Google Cloud KMS, while the bucket your organization owns lives in Google Cloud Storage. That is the layout for Anthropic's beta Enterprise Frontier Safeguards (EFS) on Claude Models on Google Cloud (Anthropic managed).